After Oskar's chat widget continues a reply that was cut short, users see part of a paragraph twice. The widget reads raw events from `client.beta.messages.stream()` in the Anthropic Python SDK, with `resumption` enabled and the `resumption-2026-10-08` beta.

With that beta, a response can stop in the middle of a content block. When the turn is resumed, the response repeats the output of the block that was cut off. The SDK marks the repetition: events for the repeated output have `replayed` set to `True`. The `.text_stream` iterator, which yields only text deltas, skips them.

```python
async for text in stream.text_stream:
    print(text, end="", flush=True)
```

Switching to this loop removes the duplicates from Oskar's widget. If he keeps iterating events for other reasons, he should check `replayed` and avoid appending output that is already on screen.